**Q: My agent ran `hostname` on our Kubernetes install of self-hosted Claude Managed Agents, I went for coffee, and now there's no pod by that name. Did something crash?**

Probably not. By default, a session's sandbox pod goes away about 5 minutes after the agent's turn ends. Ask the agent to run `hostname` again, then list the pods:

```bash
kubectl -n cma get pods
```

A pod with the name the agent reported appears beside the dispatcher's pod. The dispatcher is the component that polls the server for work and gives each session its own sandbox pod.

On this kind of install, start sessions in the environment `default`, which the Helm charts create. The quickstart's steps name `compose-sandbox`, so replace that with `default` when you start a session on Kubernetes.